A finance analyst has spent weeks chatting with an AI assistant inside her spreadsheets and wonders where those conversations actually sit. She had assumed they were filed on a company server, next to her workbooks.

Claude for M365, the Claude add-in for Office, keeps them on her own device. Office runs the add-in in a webview, an embedded browser, and the add-in writes to that webview's browser storage. Four kinds of data go there: chat history, uploaded skills, connector registrations, and sign-in credentials. Each user's device holds its own set.

Local storage does not mean that everything stays on the machine, because some of this data still leaves the device while the add-in is in use. Anthropic also does not back up the stored data, so the analyst should export it before her laptop is rebuilt or reimaged.